An operations manager at a biotech handles software purchasing. A research lead has asked her to get DrugBank working inside Claude, and she needs to know whether to open a new purchase order before approving it.

The answer depends on whether the company already uses Biopharma OS, DrugBank's intelligence product that the plugin connects to Claude. The DrugBank plugin for Claude requires an active Biopharma OS account. Existing Biopharma OS customers can connect directly, with no additional purchase.

So she checks the company's subscriptions. If the team already holds an active Biopharma OS account, the research lead can add the DrugBank plugin from the Claude marketplace and connect, and nothing further needs to be bought. If the company has no active account, it will need one before the plugin can be used.